`choices[]` always has a length of 1 in responses from the OpenAI SDK compatibility layer, which connects official OpenAI SDKs to the Claude API. No call returns alternative completions side by side. The request side agrees: `n` must be exactly 1, and any other value returns a 400 error. In the Python OpenAI SDK, with `response` being the result of `client.chat.completions.create(...)`, index 0 is the only position to read:

```python
print(response.choices[0].message.content)
```